**Claude Desktop says "Waiting to switch to the required organization." What now?**

You may not need to do anything, because the app retries by itself. In standard Claude Desktop, when other accounts are blocked, this message and its companion, "Couldn't switch to the required organization," mean the same thing: the app tried to move your account into one of its allowed organizations and didn't succeed. Apart from waiting for the automatic retry, you have two options of your own. Reopen the app, or log out and sign in again.